**New to the Plugins API here. After I upload a new version of a plugin, what do I get back if it works?**

A successful Create Plugin Version request returns HTTP 200 with a JSON PluginVersion object describing the stored version. The endpoint is `POST /v1/organizations/plugins/{plugin_id}/versions` in the Claude API, available to Claude Enterprise organizations only.

The object has twelve fields. `id` and `plugin_id` identify the version and its Plugin, and `type` is always `"plugin_version"`. `description`, `display_name` and `manifest_version` reflect the manifest. `components` lists what the version contains, `content_scan` holds its content scan, and `reach` is `remote`, `privileged`, `contained` or null. `created_at` and `created_by` record when it was created and who uploaded it, and `release_notes` repeats what you supplied, or null.

To see which version the Plugin serves, read the Plugin back, because a pinned served version stays in place.